An engineer scoping a command-line log analyzer is estimating the work in Rust. The plan lets Claude call functions that search and count log lines, and the estimate assumes the SDK will execute those functions and resend results by itself.

That assumption needs revising, because the Rust SDK has no tool runner. The tool runner is the beta helper that runs tools when Claude calls them, handles the request/response cycle, manages conversation state and provides type safety and validation. It ships in the Python, TypeScript, C#, Go, Java, PHP and Ruby SDKs.

Tool use in Rust goes through the manual loop, where the program handles tool calls, tool results and conversation management itself. The estimate should budget for code that detects a tool request, runs the function, sends the result to Claude and repeats until a message arrives without a tool use.